## Following the work secret from queue to memory download

Which credential lets a self-hosted Claude Managed Agents worker fetch a session's memory stores? It is the `secret` on the claimed work item, a credential scoped to that one session. In a sandbox-per-session deployment it makes three hops.

**Hop 1: queue to host.** The poller, either `ant beta:worker poll --on-work` or the SDK poller, stays on the host and claims work. With `--on-work`, a spawn script runs once per claimed item and receives the item as JSON on stdin. The CLI leaves `ANTHROPIC_WORK_SECRET` unset for that script.

**Hop 2: host to container.** The script pulls the value out with `jq`, exports it, and forwards it beside the session, work and environment IDs and the base URL:

```bash
#!/bin/bash
ANTHROPIC_WORK_SECRET="$(jq -r '.secret // empty')"
export ANTHROPIC_WORK_SECRET
exec docker run --rm \
  -e ANTHROPIC_SESSION_ID -e ANTHROPIC_WORK_ID -e ANTHROPIC_ENVIRONMENT_ID \
  -e ANTHROPIC_BASE_URL -e ANTHROPIC_WORK_SECRET \
  my-sdk-worker-image
```

**Hop 3: container to worker.** The image is built around the SDK worker in place of `ant beta:worker run`, because the CLI worker doesn't mount stores. Its entrypoint constructs `EnvironmentWorker` and calls `handle_item()` without arguments. The IDs come from the forwarded `ANTHROPIC_*` variables and the secret from `ANTHROPIC_WORK_SECRET`. Code that prefers to be explicit can pass `work_secret=` (Python), `workSecret` (TypeScript) or `WorkSecret` (Go).

Send the secret only into the sandbox serving that session, and never log it. Keep `ANTHROPIC_ENVIRONMENT_KEY` out of the container, since it opens every session in the environment. Running on the secret alone needs `ant` CLI 1.32.0, Python SDK 1.5.0, TypeScript SDK 0.125.0 or Go SDK 1.72.0, or later.